When a production codebase needs to move to another language or framework, engineers can write the migration rules and verification loops and leave the file-by-file translation to AI agents. The agents keep translating, compiling, and testing until the ported code behaves like the original. By Anthropic's account, work that once took years shrinks to weeks this way. Its July 2026 Claude Code migration guide calls this approach an AI code migration.